**No `helm uninstall`? Removing an MCP tunnel install that Helm didn't deploy directly**

Kubernetes installs of a Claude Enterprise MCP tunnel are often managed by Argo CD or applied with `kubectl apply`, Kustomize included. For both, the rule when removing one install is to follow the Helm instructions wherever the tool has none of its own.

**What both tools change.** Scale the deployment to zero and wait for the pods as on Helm, but leave out `helm uninstall` together with the `&&` that precedes it.

**What replaces the uninstall.** Once the pods are gone, an Argo CD user deletes this install's Application. A `kubectl apply` user deletes the resources in this install's manifests from the cluster.

**What only Argo CD adds.** Automated sync is turned off before the scale-down. Renewal pods may stay afterwards. An object that won't go away is released by removing its `argocd.argoproj.io/hook-finalizer` finalizer, for example with `kubectl edit`.

**What stays the same.** Deleting the credentials is a separate, final step that follows the token and certificate authority (CA) revocations. Start with an inventory:

```bash
kubectl -n mcp-tunnel get secrets
```

| You want to delete | Look for |
| --- | --- |
| The CA and server certificate stored by setup | `mcp-tunnel` |
| The connect token | `tunnel-connect` |
| The setup token | `tunnel-setup` |
| Your own CA | `tunnel-ca` |
| Your own server certificate | `tunnel-tls` |

The names in the cluster can differ from this table, because a name changes when you replace a connect token or your own CA. Treat the following command as a starting point and change it to name each Secret that you found:

```bash
kubectl -n mcp-tunnel delete secret mcp-tunnel tunnel-connect
```